**Besides the phase list, are there general rules Claude gets from the `/feature-dev` prompt?**

Yes. The `/feature-dev` command in the Feature Development Plugin gives Claude five core principles. The first is to ask clarifying questions. The second is to understand before acting, which means reading and comprehending existing code patterns first. The third is to read the files that launched agents identify as most important. The fourth, "Simple and elegant", puts priority on code that is readable, maintainable and architecturally sound. The last is "Use TodoWrite", which tells Claude to track all progress throughout the work.